Automatically tidying up after every agent run sounds like good hygiene, yet in Claude Managed Agents it touches the very thing a developer inspects when a run needs explaining. Scripts and tools should leave completed sessions alone unless the user explicitly asks to archive or delete them. Both actions are one-way. The sessions that remain are what the developer opens for debugging in the Console session viewer.